A workspace with Enterprise Frontier Safeguards (EFS) on applies EFS to every request sent through it, and the platform's bucket holds the safety data for it. For that reason a platform must never use such a workspace for an end customer who doesn't have EFS. That customer's requests belong in the workspace without EFS.